The utility patent workflow of the infringement-triage skill, in the ip-legal plugin of Anthropic's claude-for-legal repository, starts by describing the accused product, process or method in technical detail and identifying the patents at issue. Claude then builds a claim chart for each independent claim, mapping it element by element to the accused product. Literal infringement is addressed first. The doctrine of equivalents, indirect infringement (induced and contributory) and divided infringement are handled as flags.